A legacy Eco intent that is stuck or has expired is among the cases that one skill in the Circle Skills plugin was written for. The skill gets USDC back from a legacy Circle CLI Gateway `--method eco` deposit, where the refund recipient is fixed as the SCA's backing EOA. In the plugin's listing in the Claude marketplace on claude.com, it goes by the name recover-eco-funds.